Hana keeps a text file of favorite prompts on her laptop and pastes them into Claude Code when a familiar chore comes around. Her teammates on the museum-kiosk project keep asking her to forward the latest version over chat.

Those repeated jobs belong in subagents, scoped helpers that run inside a Claude Code session with their own context window and tool limits. Each one is defined in a Markdown file in `.claude/agents/` and has three things: a name, a description of when to use it, and the tools it may touch. A helper that verifies changes, for instance, lives in `.claude/agents/verifier.md`. Hana turns each saved prompt into such a file and checks the definitions into Git, so the whole team shares them.